The tunnel client of a Claude Enterprise MCP tunnel sends Anthropic several pieces of data when it connects. They are the tunnel ID, the names that the organization gave its routes (for example `docs`), the version of the tunnel client, and the version of the proxy. A deployment made with Helm also reports the version of the chart.